**Automatic sync of a shared document in a Zoom meeting**

Getting edits to sync automatically among participants in a collaborative Zoom App takes a Y.js document and a WebRTC provider whose room name is the meeting UUID. The first argument to the provider is the UUID returned by `zoomSdk.getMeetingUUID()`, and the second is the document:

```javascript
import * as Y from 'yjs';
import { WebrtcProvider } from 'y-webrtc';

const ydoc = new Y.Doc();
const { meetingUUID } = await zoomSdk.getMeetingUUID();
const provider = new WebrtcProvider(meetingUUID, ydoc);
```

This setup with `yjs` and `y-webrtc` is the CRDT pattern described in the Collaborative Apps guide of the Zoom plugin, in Anthropic's knowledge-work-plugins repository.